An instructional coach is preparing colleagues to use a lesson-planning tool and wonders whether they should arrive ready to discuss civic projects, links to other disciplines, and their adopted course materials. For social studies lessons made with the `k12-lesson-plan-creation` skill, included with Claude for Teachers, those questions are not meant to come up.

The skill's file `references/social_studies.md` tells Claude not to ask about three things: Taking Informed Action, which is the civic application step at the end of the C3 Framework inquiry arc; multi-discipline integration; and curriculum context. The stated reason is that they are out of scope for this skill. What the coach's colleagues can prepare instead are the inputs Claude is told to gather: grade band, topic or era, state, and optionally a compelling question and a specific standard or focus skill.